**Questions about links in Anthropic Sandbox Runtime (srt)**

*Can a symbolic link let a sandboxed command write outside its allowed paths?*
No. On Linux and macOS, Anthropic Sandbox Runtime (srt) follows symbolic links and judges the write by its destination. A link inside an allowed write path that leads out of it is refused, and a link that leads into an allowed write path behaves like any other name for that place.

*Is a hard link treated the same way?*
It is not, because a hard link is a second name for the file itself. On Linux, an outside file that already has a hard link inside an allowed write path is writable through it. A sandboxed command cannot create such a link. macOS carries no promise for such a file.

*Can a link reopen something that `denyRead` hides?*
On Linux, read-side entries match by the name they are, not by what they point at, so a link planted at an `allowRead` path cannot reopen a denied one. A `denyRead` on a file is lifted only by an `allowRead` naming that same file; a symlink to it names the link and leaves the deny in force.

*What happens when an `allowRead` entry is itself a symlink?*
On Linux it is bound back at its own name. The target's path stays hidden and its contents are reachable only through that name. If a `denyRead` entry or a credential mask lies at, inside or over the target, the deny wins and the name is absent inside the sandbox. The denied directory the carve-out goes into, anything above it, and entries that deny nothing do not count as overlaps.